Lenient Mode, the default policy in the rubric of Anthropic's Prior Authorization Review Skill (`rubric.md` in the anthropics/healthcare GitHub repository), has a rule for requests whose provider cannot be confirmed. When the provider's NPI (National Provider Identifier) is not verified, the recommended action is PENDING, and the follow-up is to request provider credentialing documentation. The request is not denied under this mode. Like all of the skill's outputs, the recommendation is a draft for the payer's human reviewers.